Two days before shipping a Linux video app built on Zoom, Priyanka notices that some method names in her code came from older notes. She is unsure whether those names are still right.

The Video SDK Linux preflight runbook, part of the Zoom plugin in Anthropic's knowledge-work-plugins repository, warns about this: "SDK/API names can drift by version; validate current names against docs/raw-docs before release." A name that was correct for one version of the Zoom SDK may differ in another, so the check belongs before release.

The runbook lists where to look. The official docs are at https://developers.zoom.us/docs/video-sdk/linux/ and https://marketplacefront.zoom.us/sdk/custom/linux/. It gives these in-repo paths for the raw docs:

```
raw-docs/developers.zoom.us/docs/video-sdk/linux/
raw-docs/marketplacefront.zoom.us/sdk/video-sdk/linux/
```

Priyanka compares each SDK and API name in her code with these references before she releases.